**`sandbox` in Claude Code managed settings**

The `sandbox` object in an administrator-deployed `managed-settings.json` controls command sandboxing for everyone the file reaches. `"enabled": true` turns the sandbox on. `"allowUnsandboxedCommands": false` never lets a blocked command retry outside the sandbox. Under `network`, the `allowedDomains` list below limits access to npm and GitHub, and `"allowManagedDomainsOnly": true` means users can't add domains.

```json
{
  "sandbox": {
    "enabled": true,
    "allowUnsandboxedCommands": false,
    "network": {
      "allowedDomains": ["registry.npmjs.org", "github.com"],
      "allowManagedDomainsOnly": true
    }
  }
}
```